After you review a commit of a plugin marketplace repository, a refresh or an auto-update in Claude Code can move the marketplace off it. Preventing that takes two steps, in order. First, bring every machine to Claude Code v2.1.324 or later, since older versions are unable to load a commit-pinned marketplace. Second, write the reviewed commit's full SHA into the `ref` field of the `github` or `git` marketplace source:

```json
{ "source": "github", "repo": "acme-corp/plugins", "ref": "a1b2c3d4e5f6a7b8c9d0e1f2a3b4c5d6e7f8a9b0" }
```